# Design note: which package mirror does Claude Science use?

Claude Science finds an organization's package mirror in a different way depending on where the code runs. The four cases need separate planning.

**Virtual machine on a person's own computer.** Claude can install both Python and conda packages from the organization's mirror. The Claude desktop app must be version 19.9903.1 or later. Mirrors that point to a private network address, or whose names end in `.lan`, `.internal`, `.local`, or `.home.arpa`, call for version 19.28495 or later. In HIPAA organizations the virtual machine doesn't use the mirror, and its packages come from public sites such as PyPI when **Domain allowlist** is set to **Package managers only**.

**Code run directly on Windows.** Support here is narrower. From desktop app version 19.39161 onward, this code can use a Python mirror, provided that the mirror needs no login.

**Connected server, lab machine, or cluster.** The machine's own configuration decides. Claude installs from the HTTPS mirror named in its `PIP_INDEX_URL`, `pip.conf`, or `.condarc`. Credentials for a mirror that requires them go in `.netrc` in your home folder on that machine.

**Machine connected with remote control.** A machine with no mirror of its own can use the mirror that an Owner saved. At connection time, the terminal names the mirror and shows where to save your login.

A plan for remote control machines should not assume that every package comes through a mirror. Packages may still come from public sites, for example when the machine's own mirror isn't reachable at the moment Claude Science starts.